**Once the Deepgram live connection is open, how does Zoom audio get in and text get out in the Zoom plugin's RTMS sample?**

In the Deepgram example of the Zoom plugin (anthropics/knowledge-work-plugins), `connection` is the live connection returned by `deepgram.listen.live` and `client` is the `@zoom/rtms` client. Each audio buffer is forwarded with `connection.send(buffer)` inside `onAudioData`. Transcripts arrive in the `"Results"` handler at `data.channel.alternatives[0].transcript`, and `onLeave` ends the connection:

```javascript
connection.on("Results", (data) => {
  const transcript = data.channel.alternatives[0].transcript;
  if (transcript) {
    console.log(`[Deepgram]: ${transcript}`);
  }
});

client.onAudioData((buffer, timestamp, metadata) => {
  connection.send(buffer);
});

client.onLeave(() => {
  connection.finish();
});
```

Empty transcripts are not logged.